At a regional library network, Hana is making an inventory of the outside tool servers that the catalog agent connects to. She would like a simple table with a label and an address for each.

The beta Claude Managed Agents API gives her both. A URL-based MCP server connection, that is, a connection to a server that supplies tools and is reached by address, is returned in API responses as `BetaManagedAgentsMCPServerURLDefinition`. The object has three fields: `type`, fixed at `"url"`; `name`, a string; and `url`, also a string.

```json
{
  "type": "url",
  "name": "catalog",
  "url": "https://example.com/mcp"
}
```

Hana copies `name` into her label column and `url` into her address column. The `type` value of `"url"` marks the entry as a URL-based connection.